**How to get a reliable brief from the law-student plugin's /case-brief skill**

These steps apply to the /case-brief skill of the law-student plugin, published in Anthropic's claude-for-legal GitHub repository.

1. **Check your recorded format.** The skill loads your preferences from `~/.claude/plugins/config/claude-for-legal/law-student/CLAUDE.md` and instructs Claude to match the depth found there. That depth may be a single line giving the rule plus the cite, or it may be a full treatment of the case.

2. **Read the case before you start.** The skill directs Claude not to brief a case you haven't read. In drill-me mode, one of the two learning styles the plugin offers, a holding check enforces this. You are asked for the holding before anything else: "You've read this case. What's the holding? One sentence." If you can't state it, you are sent back to read the case again.

3. **Paste the text when you can.** With the case text in front of it, the skill extracts the holding, rule and reasoning from the court's own words.

4. **Watch the tags if you give only a case name.** Claude then works from what it thinks it knows, and the skill forbids doing that without flagging. Each line it is unsure about must carry one of these tags:

```
[UNCERTAIN]
[VERIFY]
```

5. **Confirm before you outline.** The skill's warning reads: "Don't put a brief in your outline unless you've confirmed it against the actual case."